**How long a background Bash command lives (TypeScript Agent SDK)**

Who started a backgrounded `Bash` command decides whether it outlasts the turn. One launched by the main conversation or by a background subagent survives. One owned by a foreground subagent stops once that subagent's run is over. On Claude Code v2.1.227 or later, the short-lived kind is flagged in the tool result: `BashOutput` has `backgroundEndsWithFinalResponse` set to `true`. For a surviving command the key is left out rather than set to `false`.

```typescript
import type { BashOutput } from "@anthropic-ai/claude-agent-sdk/sdk-tools";

function endsWithSubagent(out: BashOutput) {
  return out.backgroundEndsWithFinalResponse === true;
}
```